**Creating, activating, listing and deleting reseller phone numbers in Zoom Phone**

To create carrier reseller phone numbers, send POST to `/phone/carrier_reseller/numbers` (`createCRPhoneNumbers`). Activation uses PATCH on that same path (`activeCRPhoneNumbers`), and a GET there returns the list (`listCRPhoneNumbers`). Removing a single number requires putting it in the URL:

```
DELETE /phone/carrier_reseller/numbers/{number}
```

That call has the operation ID `deleteCRPhoneNumber`. Together these four operations make up the Carrier Reseller tag of the Zoom Phone API, as listed in the `skills/rest-api/references/phone.md` file of the partner-built Zoom plugin in Anthropic's knowledge-work-plugins repository.